# Briefing: Checking Work with DataHub Skills

**Audience:** reviewers and maintainers who work on DataHub.

**Subject:** three components of DataHub Skills, a Claude marketplace plugin, that examine work already done. The descriptions follow the plugin's listing.

**Reviewing connector code.** The datahub-connector-pr-review skill holds a DataHub connector implementation up to 22 golden standards. The review spans six concerns: compliance, code quality, silent failures, test coverage, type design and merge readiness. It is intended for use when connector code is under review.

**Preparing for a re-review.** Once a pull request (PR) has received comments, a reviewer may want to know whether the author really dealt with them. The comment-resolution-checker agent exists for that question. Used before re-review, it fetches the previous review comments and classifies them by type in order to verify that they were genuinely addressed.

**Running evals.** The datahub-evals skill has a different object, namely DataHub's saved evals. It runs them and reports the answers for judging. A user can set it off by asking to "run our evals" or "run the eval suite", by pointing to one eval with "run eval urn:li:eval:...", or by asking "how are our evals doing".

**Which to use:** connector code goes to datahub-connector-pr-review, earlier PR feedback goes to comment-resolution-checker, and saved evals go to datahub-evals.